"Revert to this version" and "Make this the current version" are options in a plugin's version history in a manual Claude organization marketplace on Team and Enterprise plans. They change which version members get. Neither deletes anything, and a single version can't be deleted. After a revert, members stay on the earlier version until another is made current, even if a new version is uploaded.